A tool that always needs an ID but lets Claude choose which facts come back takes two kinds of parameter in the Claude Messages API. The ID is a string named in `required`. The choice is an array left out of `required`, with an `enum` fixing the allowed values. Schema-valid `input_examples` show calls with and without the array. The `lookup_project_status` definition, written for the fictional consultancy Meridian and shown with a truncated description, follows this pattern:

```json
{"name": "lookup_project_status",
 "description": "Returns current facts about a single Meridian …",
 "input_schema": {"type": "object",
   "properties": {
     "project_id": {"type": "string", "description": "Full Meridian job number in the format MEG-YYYY-NNNN, e.g. MEG-2026-0142."},
     "fields": {"type": "array",
       "items": {"type": "string", "enum": ["phase", "status", "lead", "hours", "deadline", "site", "client"]},
       "description": "Which fields to return. Omit to return everything."}},
   "required": ["project_id"]},
 "input_examples": [
   {"project_id": "MEG-2026-0142", "fields": ["phase", "status"]},
   {"project_id": "MEG-2024-0233"}]}
```